**Q: Suppose I decline the portfolio save during meeting prep, or I answer Claude's other questions and skip that one. What do I get?**

The `/pre-meeting` skill in Anthropic's Claude for Financial Advisors plugin treats both cases the same way: without your agreement nothing is saved to the portfolio analytics platform (for example BlackRock Advisor Center), and its analytics don't run. Claude is told not to ask again in that conversation, whether in `/pre-meeting` or in `/portfolio-rebalance-review`. The prep document is written exactly as if the platform weren't connected. It has no "pending" marker, no gap line and no figure computed in place of the analytics, and no further analytics reads are offered.